**Thinking can't trigger an early stop by matching text**

Claude may write a string during its thinking that the application chose as a signal to end the response. That occurrence has no effect in the Claude API, and generation continues. The API looks for matches only in output outside thinking. The request field involved is `stop_sequences`, so developers can pick their sequences without worrying that Claude's reasoning will happen to contain them.